A manufacturer's maintenance-scheduling agents reach their model through an in-house gateway that returns only complete responses and refuses requests for incremental output. After the team upgrades self-hosted Claude Managed Agents from 0.16.0, model calls start failing at the gateway.

Incremental output is called streaming. On an upgrade from 0.16.0 or earlier, model calls from the new release can fail when an `anthropic-messages` model gateway rejects streaming. The manufacturer's gateway is of that type, so the case applies directly.

Rebuilding the gateway isn't necessary, because the server has a setting for this situation. The team sets `inference.gateway.streaming` to `false` in the new release's settings. A team that knows about the gateway's limit in advance can prepare that value in the new release's files while the old release is still running.